**Q: We plan to deploy our Claude Enterprise MCP tunnel to two clusters, each set up with a setup token. A teammate says this will bite us when we need to swap out a certificate authority later. What's the problem?**

Your teammate is counting correctly. Each install (one deployment of the tunnel stack on a cluster or host) that uses a setup token adds a certificate authority (CA) to the tunnel. A tunnel holds at most two CAs. Two installs with setup tokens therefore take both places, and nothing is left for the new CA in a replacement.

To avoid this, share your own CA between the two clusters. That is the recommended arrangement for keeping room for a CA replacement.